An Azure workload using an Anthropic SDK does not have to write the token exchange or the refresh loop for Workload Identity Federation. It supplies the SDK's identity token option (`identityTokenProvider` in TypeScript, for example), and in SDKs where that option accepts a token provider, each refresh triggers a new call to it. The underlying sequence has three steps: obtain a Microsoft Entra token, trade it for an Anthropic access token, and call Claude. The trade is a request to `POST /v1/oauth/token`.